A consultant needs to check whether one particular Slack workspace at a client has been set up in Claude Tag. She has two kinds of identifier in her notes and isn't sure which one to filter by.

The `anthropic_beta_claude_tag_slack_workspaces` data source, part of the Anthropic Terraform provider (public beta), takes an optional `slack_workspace_id`. It expects Slack's own identifier for one workspace, the value found in the workspace object's `slack.workspace_id`, which starts with `T`. It does not take the object's `id`, which starts with `slws_`.

```hcl
data "anthropic_beta_claude_tag_slack_workspaces" "one" {
  slack_workspace_id = "T0123ABCD"
}
```

With the argument set, the result holds that workspace alone. If the workspace is not set up, the result holds nothing, so an empty result answers her question too.